The Process SEP route is how the Model Context Protocol (MCP) Governance Working Group advances substantive revisions to governance docs other than the Governance document, as well as any new governance policy. The group first reaches consensus to sponsor the change, the change is written up as a Process SEP (a proposal in MCP's SEP process), and Core Maintainers vote on it. Structural changes to the contributor ladder take this same route and add a community comment period.